Three times now, the volunteer who maintains a sailing club's race-briefing generator has confirmed that `claude-sonnet-5` may take planning help from `claude-opus-5-6`. The pairing is valid, yet the response is still `400 invalid_request_error`.

That error has a second cause in the Claude API advisor tool (beta), which lets the request's main model (the executor) consult a stronger model (the advisor) mid-generation. An invalid executor and advisor pairing returns it, and so does an advisor that requires data retention when the organization doesn't meet that requirement. Claude Opus 5.6 is such a model. If the club's organization doesn't meet the requirement, the tool's `model` field should be `claude-opus-5-5`:

```json
{
  "type": "advisor_20260301",
  "name": "advisor",
  "model": "claude-opus-5-5"
}
```

`claude-opus-5-5` is a valid advisor for a `claude-sonnet-5` executor, so the top-level `model` can stay as it is.